An operations engineer named Yuki keeps a spreadsheet of note IDs because she has no other view of what an agent's Bedrock note collection holds. The spreadsheet drifts out of date, and she wants a small Go command that asks for the contents directly.

The fit is the beta method `client.Beta.Bedrock.MemoryStores.Memories.List` in the Anthropic Go SDK. It lists the memories (the entries) of one Bedrock memory store, identified by the store's ID:

```go
// params is an anthropic.BetaBedrockMemoryStoreMemoryListParams
page, err := client.Beta.Bedrock.MemoryStores.Memories.List(ctx, memoryStoreID, params)
```

The SDK calls `GET /v1/memory_stores/{memory_store_id}/memories`. The response is cursor-paginated, with the return type `(*pagination.PageCursor[anthropic.BetaManagedAgentsMemoryListItemUnion], error)`. Yuki therefore receives a page of results, and the items on it have the type `BetaManagedAgentsMemoryListItemUnion`, not the `BetaManagedAgentsMemory` type that `Memories.Get` returns.